**Q: I've used git for years and always push with `--force-with-lease`. Surely the Blast Radius mod only watches for a plain `--force` and lets mine through?**

No, yours is held too. The Blast Radius mod for Claude Code treats `git push --force`, `-f`, `--force-with-lease` and the `+ref` form as force pushes.

For any of them, it shows the commits on the remote branch that your local HEAD doesn't have. Those are the commits that the push would drop. You then press Proceed to run the push or Cancel to refuse it. One caution from the mod's README: force pushes were checked against the command classifier, the code that recognises risky commands, and were not run in the live Claude Code tests.